A newsroom added a pod to the Helm install of its Claude Enterprise MCP tunnel, which connects Claude to the article archive. The pod shows `Running` and never becomes Ready. Its tunnel client log repeats `relay authenticated`, and the tunnel client's `doctor` command passes each check.

This pattern fits a tunnel at capacity: a tunnel client refused at the limit waits and repeats `relay authenticated`, and `doctor` passes in that case.

The confirming line is `relay reports this tunnel at capacity`. It appears only in about the first minute of the wait, so a log filtered to recent entries can miss it. The engineer should read the tunnel client's log without `--since`.

On Helm, an older capacity line from a pod that shows `2/2` under `READY` needs no action.